**Q: OAuth has lots of ways for a client to authenticate. Why did the MCP client credentials proposal pick only two?**

The narrow choice was deliberate. SEP-1046, the Model Context Protocol (MCP) proposal created on 2025-07-23, constrained the OAuth client credentials flow to these two options:

1. JWT Assertions as per RFC 7523, which it marked RECOMMENDED.
2. Client secrets sent via HTTP Basic authentication, which it allowed for compatibility with existing systems.

It gave two reasons for stopping there: maximizing interoperability and minimizing SDK complexity. Other methods, mTLS among them, were left out. Because SEP-1046 is a Final, historical record, the current MCP specification and its changelog are where the binding requirements live.